**Stating the limits of a tool, not just its function**

What a tool leaves out is worth spelling out for Claude. The example tool `get_stock_price` says it returns the latest trade price in USD, then adds that it "will not provide any other information about the stock or company." Caveats like this are one of four topics to address. The remaining three are the tool's function, the situations where it should and shouldn't be used, and the meaning and effect of each parameter. In a Claude API tool definition, all four belong in the `description` field.